**Copying the ID out of a paused response**

When code in a code execution container stops to wait for your tool, the Claude API response includes an object like this:

```json
"container": {
  "id": "container_xyz789",
  "expires_at": "2026-01-20T14:30:00Z"
}
```

The `id` value has to come back on the request that supplies your result. While programmatic tool calls are pending, a continuation that omits it is rejected. Python SDK users pass the string at the top level of `client.messages.create`, as `container="container_xyz789"`. This requirement is part of programmatic tool calling, which runs on code execution tool version `code_execution_20260120` or later. Reply promptly, because a pending call times out after about 4 minutes.